What was decided, who a person spoke with, and what has come up across any call are questions that a user might put to Claude about past meetings. A Claude marketplace listing says that its plugin makes a user's entire meeting history answerable in this way, under the phrase "Meetings as context". The plugin making that claim is Tactiq.